**Q: Do I have to create any issue labels for the re:Invent 2025 coding agent demo from Anthropic, and if so, which ones?**

A: The Long-Horizon Coding Agent demo (anthropics/riv2025-long-horizon-coding-agent-demo, now archived) requires three labels in the target GitHub repository. Its LEARNINGS.md deployment checklist gives each one a color:

- `agent-building` is yellow.
- `agent-complete` is green.
- `tests-failed` is red.

Creating them is the last item of GitHub repository setup, after the workflow files, secrets and variables. Two of the labels matter right away, because on the first run the checklist has you watch whether `agent-building` persists beyond 30 seconds or flips to `agent-complete` within 7 seconds.